**We set up the earlier HIPAA configuration for Claude Code (local mode) a while back. I figured our BAA therefore covers cloud sessions and Remote Control too. Does it?**

The earlier configuration isn't enough for those two features. A Business Associate Agreement (BAA) with Anthropic covers Claude Code cloud sessions and Remote Control only once two things are true: the unified HIPAA configuration has been applied to your organization, and an Owner has the feature turned on. The earlier configuration for Claude Code (local mode) and Cowork (local mode) qualifies for local sessions in the Claude Code CLI or the Code tab in Claude Desktop, used with a Claude for Enterprise account in an organization with HIPAA enabled.